Anthropic's example `validate_command` function, a Python allowlist check for the Claude API bash tool, is stricter than Anthropic's other bash tool examples. It turns away `&&` chaining, pipes and redirection when the operator is written as a separate word, and those other examples rely on such syntax. `cd /tmp && pwd` and `cat > fetch_joke.py << 'EOF'` would both be refused. Each application has to decide which commands and operators it allows.